User profiles are a Claude API feature that lets Anthropic distinguish the traffic of each end customer, meaning a customer who uses Claude through an organization's product or platform. Each end customer's requests are told apart from the organization's own usage and from those of its other end customers. With that separation, a restriction or a ban can apply to a single user profile instead of the whole organization.